A farm-planning app has an agent that calls a paid weather service from scripts in its sandbox. As a quick workaround, the developer pasted the service's API key into the system prompt. He would rather the real key weren't sitting where the agent's scripts can print it.

Claude Managed Agents handles this with an `environment_variable` credential kept in a vault, the platform's store for credentials. This credential type is meant for API keys that the job uses. The key is substituted at egress, the point where a request leaves the sandbox, so the sandbox sees only a placeholder and not the real value.

At session setup, he uses an existing vault or makes one with `vaults.create()`, adds the weather key as an `environment_variable` credential, and deletes it from the prompt. The weather host must also be reachable under the environment's networking choice.